**Worked example: registering an S3 bucket as External Storage in Python**

A team wants to script customer-owned storage for Enterprise Frontier Safeguards (EFS, in beta), the feature that keeps a workspace's Sealed Safety Data in a bucket in the customer's own cloud account. The bucket `acme-claude-retention` doesn't exist yet. That is no obstacle: a bucket can be registered through the Admin API before it is created, and the Claude Console fills in the setup file from the registered details.

With an `org:admin` access token in `ANTHROPIC_AUTH_TOKEN` and `ANTHROPIC_API_KEY` unset, the team runs this with the Anthropic Python SDK:

```python
import anthropic

client = anthropic.Anthropic()

storage = client.beta.organization.external_storage.create(
    display_name="Claude retention",
    provider_config={
        "type": "aws",
        "account_id": "111122223333",
        "bucket_name": "acme-claude-retention",
        "region": "us-east-1",
    },
)

print(f"id: {storage.id}")
print(f"status: {storage.status.type}")
```

The `provider_config` object says which bucket is meant. For Amazon S3, `type` is `aws`, `account_id` is the 12-digit ID of the AWS account that owns the bucket, and `bucket_name` and `region` give its name and location.

The API answers with an External Storage, which is Anthropic's record of the bucket and not the bucket itself:

```json
{
  "type": "external_storage",
  "id": "estrg_01SDCCSbTxrXDpWc1phhtcfK",
  "display_name": "Claude retention",
  "provider_config": {
    "type": "aws",
    "account_id": "111122223333",
    "bucket_name": "acme-claude-retention",
    "region": "us-east-1"
  },
  "status": {
    "type": "pending_configuration"
  },
  "setup_template_version": null,
  "created_at": "2026-10-08T17:00:00Z",
  "updated_at": "2026-10-08T17:00:00Z"
}
```

Given this response, the script prints the ID and the status `pending_configuration`; `setup_template_version` is `null` here. The team saves the `id`, recognizable by its `estrg_` prefix, because later setup steps use it.